**Q: Someone told me to add "headroom" to our image cap for Claude Fable 5.1 chats. What does that buy us?**

Fewer losses of reasoning. Claude Fable 5.1 has preserved thinking, so the Claude API checks each thinking block against the messages before it. Whenever a client-side cap strips a user-turn image, that is an edit, and the reasoning after it is lost.

Stripping exactly to the cap triggers another edit with each new image. Stripping to the cap minus a headroom makes a crossing happen once every N images. As an illustration, a cap of 30 with a headroom of 10 strips down to 20. Compute what gets stripped as a deterministic function of the append-only history. Headroom makes crossings rarer, but each one still costs the reasoning after the edit.